Out of many programs with Idira identities at a solar-panel installer, just the proposal drafter is supposed to call the Claude API. Its developer needs a way to admit that one program.

A federation rule in Claude Workload Identity Federation does this for Idira Secure Workload Access (SWA). Access narrows to a single workload when `subject_prefix` holds the full SPIFFE ID (the workload's SWA identity) and `audience` is `https://api.anthropic.com`. The `target` names the service account that the workload acts as.

```json
{
  "name": "swa-prod-my-service-account",
  "issuer_id": "fdis_...",
  "match": {
    "subject_prefix": "spiffe://prod.example.com/k8s-nodegroup/ns/my-namespace/sa/my-service-account",
    "audience": "https://api.anthropic.com"
  },
  "target": {
    "type": "service_account",
    "service_account_id": "svac_..."
  },
  "workspace_id": "wrkspc_...",
  "oauth_scope": "workspace:developer",
  "token_lifetime_seconds": 600
}
```

This example also points to the federation issuer (`fdis_...`) and the workspace (`wrkspc_...`), and it sets the scope to `workspace:developer` and the token lifetime to 600 seconds.